**If thinking is off, Claude's token count simply drops by the thinking tokens, correct? I'm building a latency estimate on that.**

Don't assume a clean subtraction. Turning thinking off does remove the thinking tokens, and that usually shortens the task. However, some Claude models move reasoning into the visible reply when thinking is disabled, so the answer can grow and give back part of the saving. Measure it on the model you plan to ship: record output tokens alongside seconds, with thinking on and with it off. Score the eval in the same test, since turning thinking off can cost a large share of quality. Confirm too that your model accepts the setting at your effort level.